**Waypoint files in the asset-comps skill**

Waypoint files are the resumable state of the asset-comps skill, which lives in Anthropic's anthropics/life-sciences GitHub repository and builds a competitive map around a drug asset. All of them are kept in one directory, `<workdir>/waypoints/`. The skill gives Claude two instructions for handling them: read the waypoint files on startup, and write them after each phase of the work.